`ahrefs-keyword-research` is an Agent Skill in Ahrefs Skills - Automations.app, a plugin of twelve read-only skills listed in the Claude marketplace. The skill finds Ahrefs keyword clusters using five factors: intent, country, volume, Traffic Potential, and SERP fit, where SERP means search engine results page.